A freelance programmer has been hired to add a chat assistant to a furniture shop's website, and the client runs on Google Cloud. He has never sent Claude a single request and isn't sure where setup begins. The first module of the Claude Academy course "Claude with Google Cloud's Vertex AI", called "Accessing Claude with the API", is the place to start. It opens with Accessing the API and Vertex AI Setup, then goes on to Making a request. For the chat itself, he can take the lessons on multi-turn conversations and system prompts. The remaining lessons cover temperature, response streaming, controlling model output and structured data. A quiz on accessing Claude with the API finishes the module.